**Q: The code-modernization assessment recommended we just buy a product, and for another system to move it as is. So the rest of the plugin is useless to us now?**

No. According to the plugin's modernize-assess command, Replace (buy or adopt a product) and Rehost (move as is) change no code, so no build command applies to either. The analysis commands still have a use, and Claude is told to say what it is. For Replace, `extract-rules` turns what the system does into the acceptance criteria that a replacement is judged against. For Rehost, `map`, `harden` and the `preflight` build check show what the move must carry along.